Tomás builds a Model Context Protocol (MCP) server for a recipe app. It offers a search tool, a pantry resource and a meal-planning prompt, and he wants each to have its own picture and its own help link.

MCP proposal SEP-973 (created 2025-07-15, status Final) gives him the pictures at that level, but not the links. It extends each of the `Tool`, `Resource` and `Prompt` interfaces with one optional field:

```typescript
icons?: Icon[];
```

The link field, `websiteUrl`, is added only to the `Implementation` object, which describes the MCP implementation as a whole. Tomás can therefore attach a magnifying glass to the search tool and a jar to the pantry resource, while a single `websiteUrl` on his server's `Implementation` covers documentation. Because SEP-973 is a historical record, he checks the current MCP specification for changes made after finalization.